Claude Cowork is a product from Anthropic that gives Claude access to a user's local files and lets it complete tasks autonomously. Anthropic describes what it offers as "agentic capabilities for non-technical knowledge work." That description accompanies Anthropic's customer Q&A with Miro, in which three Miro employees explain the workflows they run with Cowork.